A workshop instructor plans to show the full demo live on a Mac. The sandbox manager is already running in Docker, and she needs to know what to type next and how many terminals to open.

Anthropic's openshell-policy quickstart gives this sequence for the containerized NVIDIA OpenShell gateway, where `scripts/ops` runs a command in the ops container beside it:

```sh
scripts/ops make test
scripts/ops make keys && scripts/ops make check
make apply && make image
scripts/ops make openshell-settings
scripts/ops make enforce-check
scripts/ops make dispatcher                 # and, in their own terminals:
OPS_ANT_PROFILE=1 scripts/ops make reviewer
scripts/ops make audit
OPS_ANT_PROFILE=1 scripts/ops make demo
```

`make apply` and `make image` have no prefix because they run on the machine itself. After the dispatcher starts, the reviewer, audit and demo each get their own terminal. `OPS_ANT_PROFILE=1` mounts her `ant auth login` profile read-only for the reviewer and demo, and must never be set for the dispatcher.